An IT administrator named Helen looks after a Claude Code self-hosted environment for an engineering department. A contractor who works with several companies files a ticket: his session reports `This session belongs to a different organization than required`. Helen needs to know which piece of configuration the message concerns before she replies.

In a Claude Code self-hosted environment, that message relates to the `forceLoginOrgUUID` setting. The text itself describes a mismatch: an organization is required, and the session belongs to another one.

Helen therefore looks up `forceLoginOrgUUID` in the Claude Code documentation, which is where this error is directed, and reviews that setting in her own configuration. When she searches, she uses the exact spelling, with a lowercase `force` and an uppercase `UUID`.